**Decision framework in "Best practices for prompt engineering for 2026"**

Anthropic's guide "Best practices for prompt engineering for 2026," dated November 10, 2025, offers five questions for choosing techniques. First, is the request clear and explicit? If not, work on clarity first. A simple task needs only the core techniques: be specific, be clear and provide context. Specific formatting calls for examples or prefilling, which controls the start of the response. A complex task may be broken into sequential prompts, known as chaining. A task that needs reasoning calls for extended thinking if available, or chain of thought.